**A forgotten variable outranks the active profile**

Months ago, an engineer at a board-game publisher added a Claude API key to her shell startup file. Today she ran `ant profile activate` to move to the profile for her rules-explainer project, but the `ant` CLI's requests still don't use that profile's sign-in.

The old export is the cause. When `ANTHROPIC_API_KEY` or `ANTHROPIC_AUTH_TOKEN` is in the environment, it takes precedence over the active profile, and also over a profile named by `ANTHROPIC_PROFILE`. API requests carry that credential instead. `ant` says so in a note on stderr, which is easy to miss if a script discards that stream.

She can clear the variable in the current shell and check the result:

```bash
unset ANTHROPIC_API_KEY
ant auth status
```

Alternatively, with the latest `ant` and no key or token piped in, passing `--profile` makes requests ignore both variables.